**Q: What happens if I send `@Claude !restart` in the main channel, not in a thread? I tried it once and Claude told me nothing was restarted.**

At a channel's top level, Claude Tag's `!restart` targets the channel's session, the one Claude works from outside any thread. When that session exists, Claude replaces it, and the fresh session continues from where the old one left off.

Only some channels have a session of their own. In one that doesn't, there is nothing to replace, so Claude restarts nothing and tells you in a note visible only to you. That matches what you saw. If you meant to reset a particular conversation, send `@Claude !restart` inside that thread.